**Plugin marketplace (Claude Desktop on 3P)**

A plugin marketplace is a catalog file named `marketplace.json` that lists Claude plugins. For Claude Desktop on 3P, it is the recommended way to distribute an organization's plugins. An administrator hosts the marketplace either in a git repository or over HTTPS, and then adds it to the app's configuration. From that point, Claude Desktop keeps each device in sync with the catalog, in both the Claude tab and the Code tab.